**Comparison: CLAUDE.md, unscoped rules and path-scoped rules in Claude Code**

Claude Code offers three closely related places for a standing instruction: the root CLAUDE.md file, a rule with no path scope, and a rule scoped with `paths:`. A rule is a specific constraint or convention, such as a requirement that all API handlers validate input with Zod. The table follows Anthropic's June 18, 2026 article on steering Claude Code.

| Location | Loading | Token cost |
|---|---|---|
| Root CLAUDE.md | At session start, kept for the entire session | Every line costs tokens, relevant or not |
| Rule without `paths:` | Always loaded | Always costs tokens |
| Rule with `paths:` | Only when matching files are touched | Out of context during unrelated work |

The first two rows behave the same way. In the article's words, an unscoped rule is "mechanically identical to putting the content in CLAUDE.md: always loaded, always costing tokens." Moving a line from CLAUDE.md into a rule therefore saves no context unless the rule is also given a path scope.

The third row is the one that differs. A rule that concerns only `src/api/**` can name that pattern under `paths:`, and it then stays out of context while Claude works on other parts of the codebase.

Constant loading suits some content. Anthropic's article says CLAUDE.md is meant for facts Claude should hold at all times, and lists build commands, the layout of a monorepo and team conventions as examples.